**A beginner's worry about being left behind**

Yusuf is a security analyst on the night shift. His only use of AI so far has been summarizing long threat reports and sorting the alert queue. He suspects a workshop with "frontier" in its name assumes far more experience.

He is in fact the audience Anthropic describes for "Cyber at the Frontier, Level 1: Defend at the Speed of AI." The company says the workshop suits people who are new to using AI for security work, or who have only used it to read reports and sort alerts. The session moves past those tasks into hands-on defense with Claude: building a systems inventory, drafting a threat model, following one flaw from scan to draft fix with the Claude Security plugin in a guided browser simulation, and planning the first hour of an incident.